Bridging the gap between customer experience and revenue is the stated aim of one ecommerce plugin in the Claude marketplace. According to its listing, it does so through two sets of connections. One links Claude to a store's session, error, and conversion data. The other links Claude to marketing, support, and commerce platforms, where, in the listing's wording, insight is put into motion. The plugin that makes both connections is the Noibu plugin.